**Time, cost, and hardware for trying Contextual Retrieval**

About $5-10 in API usage covers a run over the full dataset, and 30-45 minutes is the expected time to finish. The machine needs Python 3.8 or later, at least 4GB of available RAM, and roughly 5-10 GB of disk space to hold vector databases. Docker is optional and serves the BM25 search portion. These figures apply to Anthropic's Claude Cookbook guide on contextual retrieval, dated September 13, 2024, which improves RAG (Retrieval Augmented Generation) by adding context to chunks.